**Q: I'm new to MCP. How many URLs does my server need to expose for Streamable HTTP, and does each client need its own server process?**

One URL path is what's required. In the Model Context Protocol (MCP) Streamable HTTP transport, revision 2026-07-28, the server MUST provide a single HTTP endpoint path that supports POST. This path is called the MCP endpoint, and it could be a URL such as:

```
https://example.com/mcp
```

A process per client isn't needed. The server operates as an independent process that can handle multiple client connections. Clients send each JSON-RPC request or notification to the MCP endpoint as its own HTTP POST.